**Seven requests for one week**

Every Monday, an operations manager named Adaeze runs a script that makes seven calls, one per day, to see how token usage moved over the week. One query to the Claude API's beta endpoint `GET /v1/organizations/analytics/usage` covers it with `time_bucket_width`, which splits the range into periods of `1d`, `1h` or `1m`:

```
GET /v1/organizations/analytics/usage?starting_at=2026-05-04T00:00:00Z&ending_at=2026-05-11T00:00:00Z&time_bucket_width=1d&group_by[]=workspace_id&limit=1000
```

She gets one row per bucket and dimension combination that has usage, and each row's `starting_at` and `ending_at` are that bucket's bounds. `ending_at` is required once `time_bucket_width` is set. The time bucket counts toward `limit`, the rows per page (default 20), so seven days across ten active workspaces can produce 70 rows. An Admin API key or a key with the `read:analytics` scope is required, and organizations with HIPAA readiness enabled get a 400 error.